A sweep with only one callable model can rank that model's parameter settings against each other, but it leaves the question "which model" unanswered. The user should hear about this limit before the run starts. Anthropic's eval-audit-and-sweep skill, from the "Picking the Right Model" workshop, accordingly instructs Claude to raise it ahead of launch whenever the model-access check leaves fewer than two models.